**Why one model reports along the way and another does not**

A support tool sends similar Claude API requests to two different Claude models. One model's responses carry extra thinking-related blocks, and the other model's responses never do. This difference need not point to a bug in the parsing code. The feature in question may be progress updates, which some Claude models write and others do not. Their presence follows from which model was called, so the first thing to compare between the two requests is the model.